**Reading step instructions only when they run**

Pre-reading every instruction file in a multi-step workflow wastes context and memory, according to a protocol-writing skill from Anthropic. Its answer is a timing rule: a file such as `references/03-protocol-intervention.md` is opened only when Step 3 executes, never earlier, and everything in it is then carried out. This rule, labeled on-demand loading, is what the clinical-trial-protocol skill in the anthropics/healthcare GitHub repository directs Claude to follow for each of its step files.